**My report broke after I changed how it groups rows**

*I'm new to the Usage and Cost Analytics API. I changed the grouping on my project report, and now it fails with a `400` that mentions a limit. How do I find out what I'm allowed to do?*

Read the error message first, because it states the limit that the request broke. Reports by project and project tag (in beta, header `analytics-usage-cost-2026-08-24`) have limits on grouping by project or by project tag, and the API rejects a request that breaks one with a `400`. The fix is on the request side: adjust the grouping until it fits the stated limit, then send it again. If your code catches the error, print the message so you can see which limit applies.